**`claude plugin eval`**

`claude plugin eval` runs a Claude Code plugin's eval cases, the test cases written for it, and reports scored results. Each case runs several times in an isolated session that has the target plugin loaded. By default the case also runs without the plugin, so the report shows the difference the plugin makes. The command needs Claude Code v2.1.269 or later.

```bash
claude plugin eval [target] [options]
```